Fatima is building an internal dashboard and needs to define a data model for what the Claude API sends back when she asks about her organization's permitted network ranges.

The Get IP Allowlist endpoint, `GET /v1/organizations/ip_allowlist` (in beta, with the required header `anthropic-beta: admin-ip-allowlist-2026-10-22`), returns a `BetaIPAllowlist` object with four fields. `type` is `"ip_allowlist"`. `enforcement` says whether the list is enforced. `ip_ranges` holds the allowed ranges, and `ip_ranges_version` is an opaque version of those ranges. Her model needs these four, as in this example response:

```json
{
  "enforcement": {
    "admin_access": {
      "type": "any_address"
    },
    "type": "enabled"
  },
  "ip_ranges": [
    "192.0.2.0/24",
    "2001:db8::/48"
  ],
  "ip_ranges_version": "308c1d686d21b8f5ba8ad995ce27a5c68ffb2278b0979e6446406b4fdb02a5ae",
  "type": "ip_allowlist"
}
```

The API serves Claude Enterprise and Claude Console organizations, but not those managed through a cloud provider.